**Our Compliance API Activity Feed has zero `anthropic_access` events as of this morning. That proves nobody at Anthropic has ever seen any of our data, doesn't it?**

It shows less than that. Those events come from Access Transparency, the Claude Platform feature that records Anthropic personnel viewing your data, and an empty result has two limits. The first is scope: the feed shows no access only for the data Access Transparency covers, which isn't every piece of data in your organization. The second is timing: an event can arrive as much as 2 business days after the access it records, so very recent access might not be in this morning's result yet.